Which label does an uploaded file carry? A developer at a garden-supply retailer asks this while sending plant-care sheets to the Claude API. Some sheets are built as `File` objects, and others are read from disk as streams, yet all of them should go up marked as plain text.

The Anthropic TypeScript SDK (`@anthropic-ai/sdk`) picks the content type by a simple rule. A `File` or a `fetch` `Response` handed straight to `client.files.upload()` keeps the type it already has. Anything without a type, a stream for example, is sent as `application/octet-stream`. The developer controls the label by setting `type`, either in the `new File()` constructor or in the options of the SDK's `toFile()` helper.

```typescript
import fs from "node:fs";
import Anthropic, { toFile } from "@anthropic-ai/sdk";

const client = new Anthropic();

await client.files.upload({
  file: new File(["Water weekly"], "fern.txt", { type: "text/plain" })
});
await client.files.upload({
  file: await toFile(fs.createReadStream("/path/to/file"), undefined, {
    type: "text/plain"
  })
});
```